**Q: My tool validator insists every entry has a `name`, and it's flagging the computer use toolset. Is the validator right? Also, could Anthropic add new actions under me without warning?**

Relax the validator for this case. On the Claude Messages API, a client toolset entry (computer use or browser use) takes no `name`:

```json
{ "type": "computer_toolset_20260801" }
```

That one entry declares a fixed set of member tools, and the dated `type` determines what they are called. Anthropic writes each member's name, description and input schema, while your application runs every call.

The member list won't grow under an existing `type`. New members arrive only with a new dated `type`, so you'll see them when you change that string.